**`span.makeCurrent()` and the scope of a Claude API call in Java**

`span.makeCurrent()` returns an OpenTelemetry `Scope` during which the span is the active one. Opened in a try-with-resources statement, it marks the block where an Anthropic Java SDK call goes, so that the application's span contains the SDK span, which contains the API span. The span is started beforehand with `tracer.spanBuilder(...).startSpan()` and ended in `finally`.

```java
Span span = tracer.spanBuilder("summarize_issues").startSpan();
try (Scope scope = span.makeCurrent()) {
    // SDK call
} finally {
    span.end();
}
```